**Q: My update script works on most of our Claude Tag Bundles, but one keeps coming back with a 400. The request is the same shape. Can't every Bundle be edited through the API?**

Not every one. Some Claude Tag Bundles are managed in claude.ai, and trying to update one of them through the Claude API's beta Update Bundle endpoint, `POST /v1/organizations/claude_tag/bundles/{bundle_id}`, returns HTTP 400. A Bundle is a named set of access that Claude can use in a Slack channel or workspace, and being managed in claude.ai is one possible explanation for your result.

The endpoint also has several specific 400 codes: `bundle_attachment_not_supported`, `bundle_on_call`, `cmek_not_ruled_out` and `cmek_operation_unsupported`. Read `error.details.error_code` in the response body to see whether one of them was returned for that Bundle.